# Getting real plugin names into a Claude Code telemetry backend

Third-party plugin names are redacted or omitted by default in Claude Code's OpenTelemetry data, but an administrator can have `plugin_loaded`, `plugin_installed`, and `skill_activated` report the real ones. The change belongs on each machine that exports telemetry, and it can sit in the `env` block of the managed settings where the exporter is configured. It consists of giving one environment variable, `OTEL_LOG_TOOL_DETAILS`, the value `1`:

```text
OTEL_LOG_TOOL_DETAILS=1
```